**Q: Surely the newest Opus is Azure-hosted on Microsoft Foundry and only the old ones aren't?**

Age doesn't predict it. Claude Opus 5.6 (`claude-opus-5-6`) can be deployed on Foundry only as Hosted on Anthropic, meaning inference runs on Anthropic's infrastructure. Four other Opus and Sonnet models share that restriction: Claude Opus 4.7 (`claude-opus-4-7`), Claude Opus 4.6 (`claude-opus-4-6`), the deprecated Claude Opus 4.5 (`claude-opus-4-5`), and Claude Sonnet 4.6 (`claude-sonnet-4-6`). For an Opus model with Azure hosting, look at Claude Opus 5.5, Claude Opus 5, or Claude Opus 4.8.

Claude Opus 5.6 has one more condition to check before you deploy. It is a Covered Model, so 30-day data retention is required unless you qualify to use it with zero data retention.